The Bundle attachment rules of Claude Tag read-only mode apply to every Claude Tag Bundle except the on-call Bundle and a channel's own Bundle. While the mode is on, attaching or detaching such a Bundle by hand on a channel, group direct message, or workspace is refused, and so is deleting it while it's attached to one of those. Anywhere else, such as the Slack defaults, attaching and detaching are allowed. The Claude Tag API is a beta for Claude Enterprise organizations only.